An application written in Rust that gives Claude tools has to manage the cycle itself: handle each tool call, supply the tool result and keep track of the conversation. This approach is called the manual loop. It is the route for Rust because Anthropic's Rust SDK lacks the tool runner, the beta helper that automates those steps in seven other SDK languages, including Python and TypeScript.